Workload Authorization Grant (WAG) is an open standard built on OAuth, the standard most apps already use to grant access. It lets agents access tools and systems with a traceable identity and scoped access. Anthropic introduced support for WAG on December 8, 2026, in Claude Tag and Claude Managed Agents, both in beta. According to Anthropic, the standard gives enterprises more control and visibility over their agents, which makes it easier to scale them securely.